Mei manages an engineering group and reads automated review reports between meetings. She wants a brief overview at the top and the worst problems right beneath it.

The analysis agent template in `system-prompt-design.md`, from the plugin-dev toolkit in Anthropic's claude-plugins-official repository, prescribes that layout. A report begins with a Summary of 2-3 sentences, then lists issues by severity from critical through major to minor, and ends with Recommendations.

```markdown
**Output Format:**
## Summary
[2-3 sentence overview]

## Critical Issues
- [file:line] - [Issue description] - [Recommendation]

## Major Issues
[...]

## Minor Issues
[...]

## Recommendations
[...]
```

Each critical issue has three parts: the file and line where it occurs, a description of the issue, and a recommendation. Mei can ask whoever writes the agent's system prompt to copy this block under its Output Format heading.